**Q: I'm just getting started with Anthropic's beta Agents API. How do I make a new agent, and how can I see the ones that exist?**

Both operations use the same path, `/v1/agents`, and the HTTP method decides which one you get. A `POST` to that path creates an agent, and a `GET` to it lists agents:

```
POST /v1/agents
GET /v1/agents
```

The Claude API reference names these operations Create Agent and List Agents. Neither path contains an agent ID. The ID appears only in the paths that act on one particular agent, such as `GET /v1/agents/{agent_id}`. The Agents API is documented in the beta part of the Claude API reference.